Last night Omar, who writes and sells walking-tour scripts for his city, submitted a complaint to Anthropic about a Claude user copying one of them. This morning he is unsure whether he will ever hear anything back, and he is thinking about sending the same complaint again to be safe.

Anthropic describes what follows a copyright infringement notice in three steps. Where possible, it confirms that it received the notice, reviews it, and tells the person who filed it what it decided. The qualifier "where possible" applies, so these steps are not guaranteed in every case. Omar's notice had to include contact information such as an address, telephone number and e-mail address. If the decision arrives and he disagrees with it, the decision notice from Anthropic explains the review options available to him.